**Selecting federated identities in a Claude API cost report**

Federated identities cannot be listed in `actor_ids[]`, since that filter works on tagged IDs and a federated identity lacks one. Their cost is isolated by kind of identity, using the value `federated_actor`. The other kinds that can be chosen the same way are `user_actor`, `service_account_actor` and `api_actor`. All four are values of the `actor_types[]` filter on `GET /v1/organizations/analytics/cost`, the Claude API's beta Get Cost By Dimension endpoint.